Someone who can reproduce a bug in a Model Context Protocol (MCP) SDK or project should open an issue on the affected repository, and someone unsure how to use MCP should begin with the documentation. Neither case is a reason to ask for help on the project's chat server, because the MCP Contributor Discord is for contributors to the protocol and its projects and does not act as a support channel.